**Q: I'm in-house at a fintech. Am I right that the product-legal launch review covers state-level rules such as money transmission licensing, and not only federal law?**

You are. The launch-review skill in Anthropic's claude-for-legal repository adds a financial/fintech overlay, a list of sector regimes that Claude surfaces before calibrating severity. On the state side, it names money transmission licensing (MTLs across about 50 states plus DC) and state UDAP. The overlay also lists GLBA (NPI, Safeguards Rule, Reg P), CFPB UDAAP, bank-partner sponsorship requirements and "true lender" exposure, Reg E / Reg Z where applicable, and FINRA if brokerage is involved.